**Q: Edge case in math-proof siege: a worker writes out the entire proof of the main claim, then dies before finishing its file. Does the proof count?**

A: It does, under the single exception that the `/math-proof:siege` plan brief makes for partial (cut-off) files. The file must hold a complete written proof or refutation of the claim tagged [GOAL] in the ledger, or of an earlier goal, since raised, that the audit rule still covers. That proof then counts as "in hand" for the audit rule exactly as if the file were finished. The judge also writes the settled [GOAL] ledger line, using that query's stem, such as `round3_q2`, as the locator that points to the evidence. The verify queries, in which separate workers check the written proof, then decide.